**I saw a "Verified" label on the Patsnap IP Plugin in the Claude marketplace. That's about who made it, right?**

Yes. In the Claude plugin marketplace, "Verified" is a developer tier, and the marketplace defines it this way: "Verified plugins come from developers whose identity Anthropic has verified." The Patsnap IP Plugin carries that tier, so Anthropic has verified the identity of its developer, Patsnap. The same listing files the plugin, a tool for patent search and intellectual property analytics, under three categories: Legal, Law and Reference docs.